**Q: I added github.com to our bundle, but sessions behind the self-hosted Agent Proxy still get "this host is served by a built-in integration". What bundle setting am I missing?**

None. The error `this host is served by a built-in integration` means the Agent Proxy refuses that host for this Claude Code session, and changing the bundle, where hosts are normally allowed, doesn't change that. Because the host in your case is `github.com`, check that you meet the Anthropic-managed git requirements. For `github.com` or any other host that returns this message, contact your Anthropic account team if sessions still need to reach it.